**Q: My prompt tells Claude exactly what to do on the desktop. Surely text on some webpage can't override that?**

It can. With the computer use tool on Claude Platform, a model such as `claude-opus-5-6` may in some circumstances follow commands it finds in content, even when they conflict with your instructions. This is prompt injection: directions placed on a webpage or inside an image might override what you asked for or lead Claude into mistakes. Anthropic has trained the model to resist such injections, but a carefully written prompt isn't a sufficient safeguard. Limit the risk by isolating Claude from sensitive data and sensitive actions, for example by withholding account login information and using a dedicated virtual machine or container with minimal privileges.